**Path patterns in Claude Tag access bundles**

Path patterns were added to the allowed domains in Claude Tag's access bundles in the Claude Code 2.1.352 release (December 17, 2026). They gave admins finer control over an allowed domain: a pattern lets an admin permit only some paths on that domain rather than all of it.